A ski resort operator runs its staff tool for lift maintenance notes in a Claude organization created last winter. An older organization at the company has Legacy zero data retention (Legacy ZDR); the new one doesn't. The developer hopes that one approval will give the new organization the same arrangement.

The relevant feature is the data retention exemption, requested through the application for Enterprise Frontier Safeguards (EFS, in beta), and it won't do that. The exemption lets an organization that already has Legacy ZDR use supported Covered Models, the models that require data retention, under Legacy ZDR. It never switches Legacy ZDR on, so the new organization stays without it. The older organization is the candidate, provided that it is for internal use and doesn't have HIPAA readiness turned on. An organization that fails either condition isn't covered.